Endpoint coverage of the IP allowlist (beta) in a Claude Platform organization spans two groups, and it holds whether the request carries an API key or a Workload Identity Federation token.

* **Claude API:** Messages, Message Batches, Token counting, Models, Files, and Skills.
* **Claude Managed Agents:** Agents, Sessions, Environments, Vaults, and Memory stores.

Requests to these endpoints from an address outside the organization's trusted IP ranges are rejected. For Claude Managed Agents, the check stops at the endpoint. The agents themselves aren't covered, and neither is any networking in the Claude Managed Agents runtime.